Claude Motion, which Anthropic put into beta on October 8, 2026, builds its animated explainers as code rather than through a video generation model. One consequence, as Anthropic describes it, is editability: any word, number, or timing in the animation can still be changed after it has been made, since the animation itself is code.